**Reference catalog: analysis work in Claude Science**

Anthropic's Claude Science product guide identifies analysis as the part of research that holds most of the toil. In its "Analyze" stage, Claude Science runs pipelines end to end, using persistent kernels, agents that run quality control (QC) on their own outputs, and branching for alternative approaches. The use cases in the guide can be grouped by subject.

**Cells, genomes and evolution**
- Single-cell RNA-seq work includes clustering, marker identification and treatment-response analysis.
- Genomics starts from FASTQ, a file format for sequencing reads, and proceeds through alignment, QC and variant calling.
- CRISPR screens are covered for both design and analysis.
- Phylogenetic and evolutionary analysis has its own entry.

**Proteins**
- Proteomics is covered for quantitation and for interpretation.
- Protein structure prediction and homolog search are listed alongside it.

**Cheminformatics**
- ADMET prediction (absorption, distribution, metabolism, excretion and toxicity) is the first task named.
- Similarity search is the second.
- Structural alert flagging is the third.

**Dispatched computation**
- Parameter sweeps and machine learning (ML) modeling are dispatched to SLURM, a cluster job scheduler, or to a remote GPU.

The final entry is the one that names where the work is sent. The other entries describe the kind of data or the scientific question that Claude Science works on.